**Q: I just ran an incoming demand letter through the cease-and-desist triage in Anthropic's ip-legal plugin and got a memo with a recommendation. What happens after that?**

The last step of receive mode is Step 7, "Hand off." The `/ip-legal:cease-desist` skill, part of the ip-legal plugin in Anthropic's claude-for-legal repository, routes the matter based on two inputs: the recommendation in the triage memo and your confirmation. Each outcome has its own route. A firm response goes to send mode. Negotiating starts a holding letter or negotiation track. Pre-empting or filing to cancel is escalated to outside counsel. Complying or ignoring is logged, the legal hold is issued or confirmed, and the triage record is closed. If no matter exists and the matter is material, Claude is told to offer to create one.